Working over SSH on a cloud machine, Diego approves access to his error tracker in his laptop's browser, and the page that follows fails to load.

This is expected in the Sentry autofix quickstart (anthropics/claude-quickstarts). The login starts with:

```bash
npm run sentry-login
```

It prints a URL, where the user approves the organization. On Sentry's screen, only **Inspect Issues & Events** and **Seer** stay checked. On a remote machine, the browser's redirect to `localhost:8976` fails to load, so Diego copies that final URL and pastes it back into the terminal.

The script then stores an `mcp_oauth` credential in the vault, probes it, and prints a `credential: validation status` line. A status of `invalid` points to the quickstart's SSO limitation, where the organization rejects the user-bound token.